**Could someone loosen the review rules in a pull request?**

A repository administrator, Dmitri, worries that a contributor could edit the files that govern review and make every later change easier to merge. Claude Approvals, the feature driven by `.claude/approvals.yml`, has a term for these: protected files. A protected file controls how pull requests are reviewed, so an edit to one can weaken the review of later pull requests. If a rule covers such a file, Approvals requires a person on a change to it.

Dmitri doesn't write the list, because it is built in:

* Every policy file, and everything under `.claude/classifiers/`
* `REVIEW.md` at the repository's root
* `.gitmodules`, `.gitattributes`, symlinks, and submodule pointers
* Any file named `CODEOWNERS`

He shouldn't rely on anything else being protected. Other sensitive files need a rule of his own.